**Q: Since Claude generates dashboards for us, isn't it most efficient to visualize every program and every metric in one big push?**

That approach is a common pitfall. Organizations that try to visualize everything simultaneously often abandon the effort when it becomes overwhelming.

An incremental path works better. Have Claude build one dashboard for your most important program or campaign, get comfortable updating it regularly, and fold those updates into your quarterly routine. When that feels effortless, add more programs, move to more sophisticated analysis, or create reports for specific audiences such as board members or donors.